**A teammate says one environment variable fixes the Bedrock content-type error in Claude Code for good. True?**

Not for good. Your teammate means this setting:

```text
CLAUDE_CODE_DISABLE_BEDROCK_CONTENT_TYPE_GUARD=1
```

It suppresses the check in which Claude Code rejects an Amazon Bedrock streaming response whose content-type isn't `application/vnd.amazon.eventstream`, and it is intended for the period while the gateway is being fixed. The error disappears, but the cause remains. Claude Code doesn't decode a binary body that arrives under a rewritten header, so the affected requests fall back to a slower non-streaming path.

The real repair happens on the gateway or proxy: it has to pass Bedrock's streaming response body and `Content-Type` header through unmodified.